**Connector user counts that were `null` now have numbers**

*Get Connector Usage, Claude Enterprise Analytics API. `managed_auth_distinct_user_count` used to be `null` for some rows and now isn't. Why?*

An undercount was fixed, as announced on November 23, 2026. In chats reached by the session counting change (the new rule for when a chat in Chat and Cowork unified counts as a session), both `individual_auth_distinct_user_count` and `managed_auth_distinct_user_count` left out users who had used a connector. For most organizations, they now include most of those users. Expect values that can be higher, or a number where `null` appeared. Data for November 19, 2026 (UTC) onward is affected, so counts you pulled for those days can change, while earlier days are not recounted.